**`CLAUDE_CODE_DISABLE_REFUSAL_FALLBACK` in Claude Code**

`CLAUDE_CODE_DISABLE_REFUSAL_FALLBACK` is an environment variable that Claude Code reads to decide whether to change models after a safety flag. Setting it to `1` turns off the automatic model switch that happens when a safety classifier flags a request. The same behavior is what the `switchModelsOnFlag` setting controls, so the variable and the setting address one feature. A shell example for macOS, Linux or WSL:

```bash
export CLAUDE_CODE_DISABLE_REFUSAL_FALLBACK=1
claude
```